**Q: Bedrock course on Claude Academy: which part covers PDFs and prompt caching? How long is the quiz?**

Both topics are in the "Features of Claude" module of the "Claude with Amazon Bedrock" course. The module has six lessons, in this order:

1. Extended thinking
2. Image support
3. PDF support
4. Citations
5. Prompt caching
6. Rules of prompt caching

The module ends with the "Quiz on features of Claude", which is listed at 3 minutes and is quiz 6 of the 8 in the course. It comes directly after "Rules of prompt caching", and the next lesson is "Introducing MCP", which begins the Model Context Protocol module.